`generate_sql(prompt)` is the Python function in the Claude Cookbook guide "Text to SQL with Claude" (September 23, 2024) that sends a Text to SQL prompt to the Claude API. It calls `client.messages.create` from the `anthropic` package with the model `claude-sonnet-5-5` and `max_tokens=1000`, and the entire prompt travels as one user message.

```python
from anthropic import Anthropic

client = Anthropic()
MODEL_NAME = "claude-sonnet-5-5"

def generate_sql(prompt):
    response = client.messages.create(
        model=MODEL_NAME,
        max_tokens=1000,
        messages=[{"role": "user", "content": prompt}],
    )
    return "".join(block.text for block in response.content if block.type == "text").strip()
```